Search result citations in the Claude API are block-based: a `search_result_location` citation uses `start_block_index` and `end_block_index` to name a range of text blocks in the `content` array of a `search_result` block, and `cited_text` returns the text of that range. This model is not unique to search results. Custom content documents in Claude's Citations feature follow the same one. In that model the developer supplies the content as text blocks, and the way those blocks are split determines how narrow or broad each citation can be.